Given one Anthropic access event shown on a design collaboration tool's admin page, how can its developer tell that this exact content was committed to the signed record? The Access Transparency transparency log (beta, Compliance API) answers with an inclusion proof, an audit path of hashes leading to the root.

For each new event the Activity Feed serves:

1. Rebuild its leaf entry (a version byte plus canonical JSON) under each leaf version whose fields include every optional field the event has as a string, or under every version if it has none.
2. Hash each as `SHA-256(0x00 || entry)`.
3. Fetch the inclusion proof.
4. Walk the audit path from each leaf hash, at the event's index, up to the verified checkpoint's root hash.

One match verifies the event. If none reproduces the root, the served event is not the event the log committed.